The failure `agent_archived_error` appears on the next trigger of a Claude Managed Agents (beta) scheduled deployment once a subagent of the deployment's agent has been archived. That trigger writes a failed deployment run and pauses the deployment. Recovery takes three steps in order. First, update the agent so that the subagent is removed or replaced. Second, update the deployment with the same agent ID in `agent`, which moves it to the latest version; a deployment otherwise keeps its version. Third, unpause it with `client.beta.deployments.unpause(id)`.